The `effort` parameter controls how deeply a model thinks, and its default depends on the model. Claude Fable 5.2 defaults to `high`, and Claude Opus 5.5 defaults to `medium`. A Messages API request migrated from Claude Opus 5.5 that leaves `effort` out therefore runs one level higher on Claude Fable 5.2. Set the value explicitly, repeat your effort sweep (a comparison of effort levels) on your own evals, and take new baselines for cost and latency.